**Hovering over an element by its tag**

To hover over a link that an earlier `read_page` or `find` call tagged `[ref_5]`, Claude's browser use tool (`browser_toolset_20260801`) sends the tag back inside the call's `target`. Here is the `input` of such a `hover` call:

```json
{"target": {"type": "ref", "ref": "ref_5"}}
```

This object is called a `RefTarget`. Besides `hover`, it works with the five clicks (`left_click`, `right_click`, `middle_click`, `double_click`, `triple_click`). It is also what `scroll_to`, `form_input` and `file_upload` take, and those three members cannot be aimed by pixel coordinate.